**Q: How do I get the cost for federated identities? I can't find an ID to filter on.**

Federated identities have no tagged ID, so the `actor_ids[]` filter cannot select them. On the Claude API's beta Get Cost By Dimension endpoint, `GET /v1/organizations/analytics/cost`, use `actor_types[]` instead, which filters usage by the kind of identity it is attributed to. It accepts four values: `api_actor`, `federated_actor`, `service_account_actor` and `user_actor`.

```
GET /v1/organizations/analytics/cost?starting_at=2026-03-01T00:00:00Z&actor_types[]=federated_actor
```

To compare the kinds side by side, add `group_by[]=actor_type`, which breaks cost out per kind of identity.